Hannah, a release engineer at a weather app company, is moving an automation account out of the staging area of her Anthropic organization and into the production one. She wants to see where it belongs now, add the new place and drop the old one.

The Anthropic TypeScript SDK handles a service account's workspace memberships under `client.organization.serviceAccounts.workspaces`. `list` sends GET /v1/organizations/service_accounts/{service_account_id}/workspaces and returns `ServiceAccountWorkspaceMembersPageCursor`. `add` sends POST to the same path and returns `ServiceAccountWorkspaceMember`. Both begin with the service account ID. For `remove`, the first argument is the workspace ID instead; it sends DELETE /v1/organizations/service_accounts/{service_account_id}/workspaces/{workspace_id} and returns `WorkspaceRemoveResponse`.

```ts
const memberships = client.organization.serviceAccounts.workspaces;

await memberships.list(serviceAccountID, { ...listParams });
await memberships.add(serviceAccountID, { ...addParams });
await memberships.remove(stagingWorkspaceID, { ...removeParams }); // workspace ID first
```